Finding the edit that broke preserved thinking on the Claude API starts with a hash your client logs for the parts bound to each thinking block: `system`, `tools` and the earlier `messages`. Wherever that digest changes, you are looking at the request that follows the edit. Line your request-building code up against that point using the first-break turn, which `drop_block_probe.py` reports as `first_break_turn`. For an overall baseline, take the fraction of conversations that have a first break at all.